Fable always appears in Claude Code's `/model` list on the Anthropic API, following a change in version 2.1.277. There is a single case in which the entry is greyed out: the organization's settings disable it. Otherwise Fable is shown normally in `/model` for Claude Code users on the Anthropic API.